**Decision Guide: What to Do When a Major Setback Hits**

This guide draws on the Adversity Response Planning skill in Anthropic's Bio-Research plugin.

**Is the setback unusual?** Probably not. The skill treats adversity as inevitable and lists familiar forms: funding that runs out, a key collaborator who leaves, results that don't support the hypothesis, a competitor who scoops you, technology that doesn't work as advertised, and biological assumptions that prove false.

**Should you act at once?** The skill's crisis protocol says to take 2 days to think before acting on a major setback. That protocol is one of four Resilience Rituals. The others are a weekly check-in on what went wrong and what was learned, a monthly ensemble review, and growth tracking that records skills gained through adversity.

**Which attitude are you holding?** The skill's "crisis mindset" marks "This is a disaster that delays me" as wrong and "This is the crisis I've been waiting for—don't waste it" as right.

**Which path are you on now?** In the skill's Ensemble View, a researcher chooses an ensemble of possible projects built around a constant core theme. Alongside the original plan sit paths for a failed assumption, for a technical barrier and for being scooped, and all of them lead to impactful results. The task after a setback is to discover which path applies. The monthly ensemble review keeps this family of projects current.

**Can the project be widened?** The skill's PROTAC example did so. Molecules designed to degrade a specific kinase failed on that target and were then tested systematically across the kinome, the full set of kinases. The work mapped the degradable kinome and showed that target engagement does not equal degradation, an outcome the skill rates as more influential than success with the original plan.